**We've already set model and effort limits in our Claude Enterprise org. I assume those still hold if I turn on the Auto model router?**

That assumption is mistaken for the three models Auto uses. Turning on Auto overrides any model and effort limits on Claude Haiku 5.5, Claude Sonnet 5.5, and Claude Opus 5.5 in the unified Claude experience. Enabling it also changes the default: Auto becomes the default either for the whole organization or for the custom roles you choose. Auto is the model router, announced in beta on December 14, 2026 for eligible organizations, that picks the model and effort level for each new chat.